A stranger on a forum posts a file that promises to make Claude great at podcast editing, and Noor, a freelance producer, is tempted to upload it.

She should first ask whether she trusts the author. The file is a Claude plugin, and plugins may include local MCP servers, which run on her own computer with the same permissions as any other program she runs. A plugin's local MCP server runs in Claude Cowork and Claude Code, and it does not run in chat. For this reason, plugins should be installed only from trusted sources.

Organizations on an Enterprise plan have controls for this. An admin may restrict which plugins members can install, or disable local MCP servers entirely. An Enterprise employee who can't install a certain plugin may be running into one of those admin settings.